Five people at an interior-design studio share a claude.ai Team plan, and one of them also experiments with a room-layout tool from her individual Claude Console account. She wants a script that pulls spending history and goes looking for an Admin API key, the kind of credential that Claude Console organizations use for the Usage and Cost Analytics API (beta).

Neither account gives her one as it stands. The Admin API isn't available to organizations on the claude.ai Team plan, and an individual Claude Console account can't create an Admin API key.

The way forward is through a Console organization. If her company already has a Claude Console organization, she can use the Admin API with that organization. Otherwise, her individual Console account must first set up an organization on the Organization settings page in the Claude Console, at `platform.claude.com/settings/organization`.